**Q: A friend told me that some people use the Epilepsy Foundation's Sage like a journal. Is that really a thing, and could it remember what they wrote?**

The diary use is real, according to David-Alexandre Jost, the Foundation's Chief Technology and Innovations Officer. He told Anthropic that the weekly analysis of conversations showed many power users treating Sage, the Foundation's Claude-powered assistant, as a diary and wanting it to remember. He explained that a lot of people in the epilepsy community live with cognitive challenges, so a conversation from a few days earlier can be hard to recall, and having Sage hold those details matters to them. At the time of the interview, though, Sage could not remember, because every session started fresh.